For a board-game publisher's balance-testing tool, an agent writes and runs simulations of thousands of dice rolls. The work is pure computation, so the developer sees no reason to give the place where it runs open network access.

Claude Managed Agents (beta) handles this with an environment, the cloud setting that a session runs in, configured with limited networking. In the Anthropic C# SDK:

```csharp
using Anthropic.Models.Beta.Environments;

var environment = await client.Beta.Environments.Create(new()
{
    Name = "my-dev-env",
    Config = new BetaCloudConfigParams { Networking = new BetaLimitedNetworkParams() },
});
```

`BetaCloudConfigParams` selects a cloud environment, and the empty `BetaLimitedNetworkParams` limits its networking. Three settings exist for jobs that need more: `AllowedHosts`, `AllowPackageManagers` and `AllowMcpServers`. They should be set only if the job needs them, and this simulation leaves all three alone. The call belongs in a setup step that saves `environment.ID` for later sessions.